**How Three Multi-Agent Patterns Fail: A Comparison**

Each coordination pattern in Anthropic's post "Multi-agent coordination patterns" (April 10, 2026) has characteristic weaknesses. The table compares selected failures in three of them.

| Pattern | How agents coordinate | Failure | Mitigation or caveat |
|---|---|---|---|
| Agent teams | A coordinator spawns persistent, independent workers | Two teammates on the same codebase, database or file system edit the same file or make incompatible changes | Careful task partitioning and conflict resolution mechanisms |
| Message bus | Agents publish and subscribe, and a router delivers messages | The router misclassifies or drops an event | LLM-based routers add semantic flexibility along with their own failure modes |
| Shared state | Agents read and write a persistent store directly | Agents duplicate work or pursue contradictory approaches | Locking, versioning and partitioning for duplicate work and concurrent writes |

For agent teams, shared resources compound two existing problems: the requirement that teammates' tasks be independent, and the difficulty of detecting when the work is complete.

A routing mistake in a message bus produces a silent failure, in which the system handles nothing but never crashes. That is why Anthropic describes routing accuracy as critical.

Shared state is less predictable in its outcomes, since its behavior arises from how agents interact and not from a top-down design. It does have an advantage when a component goes down. In orchestrator and message-bus systems, everything halts if the coordinator or router fails. Shared state has no such single point of failure, so the remaining agents keep reading and writing after any one agent stops.